**Typing a URL or code in the middle of a spoken chat with Claude**

Someone talking aloud with Claude may reach a point where a link or a piece of code needs to be entered exactly. Another person may have typed the first few messages and now wants to keep going with their hands busy. Neither has to open a new chat. A single conversation can hold both typed and spoken turns, with the previous context kept across each change. This ability belongs to Claude voice mode, a beta feature offered on every plan on iOS, Android, Claude Desktop, and the web.